# Which Claude Code users get an hour of prompt cache without configuring anything

If you sign in to Claude Code with a Claude subscription and haven't passed your plan's included usage, your main conversation's cache can survive an hour of inactivity with no setup. Most requests outside that conversation, for example a subagent or a compaction, still expire after five minutes. The exception is a few helper requests managed by Anthropic on the server side, which also last an hour. No other billing arrangement receives the one-hour time to live (TTL) automatically; elsewhere you have to select it.